Python code can reach Claude on Amazon Bedrock without the Anthropic SDK by using AWS's own library, Boto3. You then serialize the request yourself, set `anthropic_version` to `bedrock-2023-05-31` inside it, and name the model outside the body in `modelId`. The call that sends it is `invoke_model` on a `bedrock-runtime` client, and its reply body must be read and parsed as JSON to get `content`.

```python
import boto3
import json

bedrock = boto3.client(service_name="bedrock-runtime")
response = bedrock.invoke_model(
    body=json.dumps(
        {
            "max_tokens": 256,
            "messages": [{"role": "user", "content": "Hello, world"}],
            "anthropic_version": "bedrock-2023-05-31",
        }
    ),
    modelId="global.anthropic.claude-opus-5-6",
)
print(json.loads(response.get("body").read()).get("content"))
```

As a Covered Model, Claude Opus 5.6 has a data retention requirement to meet first.